A backend developer has been using Claude Code under his company's Claude for Teams login. This week the platform group asks everyone to sign in through a new internal service that routes requests to the company's cloud provider. He assumes he will be connected to both at once and will keep everything the old login gave him.

That assumption is wrong. The internal service is Claude apps gateway, Anthropic's self-hosted gateway between Claude Code clients and a model provider. Claude Code uses one sign-in at a time, so a gateway sign-in takes the place of a Claude for Teams or Enterprise login instead of being added beside it.

One consequence affects him directly: gateway sessions don't fetch the server-managed settings set in the claude.ai admin console. His administrators have to deliver those settings from the gateway's `managed` block.